Deciding which reps receive work in LeanData involves several adjustments: putting someone into a pool or taking them out, pulling a rep from the rotation, restoring a rep's turn, and altering their share, count or place. Admins can make each of these changes by asking Claude once it is connected through the LeanData MCP, a plugin in the Claude marketplace.